# Choosing how Claude Code authenticates to your OpenTelemetry collector

If the collector set in the Enterprise Admin Console needs a credential, Claude Code in the terminal can supply one in two ways. It can reuse the credential for model requests (**Collector authentication** set to **Reuse the inference credential**), or it can send headers from an **OTLP headers helper script**. The way developers sign in decides what reuse actually sends.

| How developers get their credential | What reuse sends to the collector |
| - | - |
| **Helper script**, gateway sign-in, or identity provider | The bearer token, if there is one |
| In-app Google sign-in | No token, because Claude Code doesn't reuse the Google token |
| In-app Workforce Identity or Entra ID sign-in (Claude Code 2.1.345 and later) | The developer's access token |

**Reuse fits only a collector that you operate.** The bearer token can make model requests as the developer. The in-app access tokens aren't limited to Claude: the Google Cloud token opens everything the developer can reach in Google Cloud, and the Microsoft token opens the Azure AI services the developer can reach. Developers see the collector's host on the sign-in screen, in the row `Telemetry collector that also gets your token`.

**Reuse can leave gaps.** Once the token expires, data goes out without a valid token until the next model request. Whatever the collector refuses in that window is lost.

**The headers script is the way to send a credential with in-app Google sign-in**, and with sessions that don't use your console connection. Set it in the console and install it on each computer. Its headers accompany the data from every session, and an `Authorization` header among them replaces the reused token. The script runs only on a computer that accepts your organization's commands.